A user whose ai-governance-legal configuration is missing or unfinished is sent to `/ai-governance-legal:cold-start-interview` before any inventory work starts. The test is whether `~/.claude/plugins/config/claude-for-legal/ai-governance-legal/CLAUDE.md` exists and whether `[PLACEHOLDER]` markers remain in it. Reading that file is the first instruction Claude receives from the ai-inventory skill, the EU AI Act per-system inventory in Anthropic's claude-for-legal GitHub repository.